**Task budget cost of a one-sentence prompt**

A task budget, the advisory token allowance in `output_config.task_budget` (Claude API beta header `task-budgets-2026-03-13`), is reduced by what Claude generates, so a small request can still spend a large share. The first request in Anthropic's audit example holds only a short user message of about 20 input tokens. The reply consists of thinking and a `tool_use` block totaling 5,000 tokens, and that amount is deducted, leaving about 95,000 of the 100,000-token budget.